An organization can have a script produce the request headers that Claude Desktop sends when it fetches configuration from the organization's bootstrap server. The script is invoked without arguments and must print a JSON object such as `{"Authorization": "Bearer …"}`. Its output is kept for a few minutes rather than regenerated on each fetch. If the static `bootstrapHeaders` key defines the same header, the script's version overrides it. To enable this in Claude Desktop 1.32885.1 or later, put the executable's absolute path in the string key `bootstrapHeadersHelper`, using an MDM profile or the local configuration file.